A consultant copies an old configuration file to a new laptop and starts Claude Code. It reports an error about one value, and the summaries of the model's thinking that he used to read don't appear.

Both effects trace to Claude Code 2.1.89. His settings.json contains `cleanupPeriodDays: 0`, which that release began rejecting with a validation error. Previously the value had silently disabled transcript persistence, so transcripts were not kept. He needs to remove or change it.

The same release stopped generating thinking summaries by default in interactive sessions. To restore them, he sets `showThinkingSummaries: true` in settings.json:

```json
{
  "showThinkingSummaries": true
}
```

With the zero gone and this line added, that validation error is resolved and his interactive sessions generate summaries again.